Streaming with server-side fallback can produce a response with two authors. Server-side fallback is the Claude Platform beta (header `server-side-fallback-2026-07-01`) that retries a refused request on another model in the same API call, and in a stream the second model may take over after text has already arrived. The first model then accounts for the opening of the response and the fallback model for the continuation. Apps that label or log which model wrote a response need to watch for this handover.